**Code review question: my colleague's handler catches a Claude refusal and simply resends the messages to another model. Anything missing, cost-wise?**

Yes, the token. A hand-written retry must send the token from the refusal to redeem fallback credit. That credit matters when the conversation was cached: prompt caches belong to one model, so the retry writes the conversation to the fallback model's cache, and fallback credit bills the part that was already cached at the read price instead.

On Claude Platform, both server-side fallback and client-side fallback apply the credit for you, so only retries that you write yourself need this step. Either pass the token along in the handler or switch to one of those two forms of fallback.